"Preparing your security program for AI-accelerated offense," an Anthropic article, includes advice for those without a security team: small organizations, solo developers and open-source maintainers. Anthropic says the same risks apply to them but the actions are simpler. It names four: turn on automatic updates, prefer managed services over self-hosting, use passkeys or hardware security keys on every account that supports them, and enable the free security tooling on the code host.